**An overnight translation job that fails under load**

A developer runs a nightly job that translates thousands of product descriptions for an online furniture shop. Small test runs succeed, but once the job sends many requests in parallel, the Claude API starts answering with HTTP 429 and the error type `rate_limit_error`.

One cause of a 429 on the Claude API is exceeding a per-minute limit, and there are three of them:

- Requests per minute (RPM)
- Input tokens per minute (ITPM)
- Output tokens per minute (OTPM)

Going over any one of the three produces the error. Counting calls alone therefore does not explain every failure: the job may be within its RPM limit while long descriptions push it past ITPM, or long translations push it past OTPM. This kind of 429 is retryable. The developer reads the `retry-after` header, waits that many seconds and sends the request again.